Self-hosted Claude Managed Agents is the product in which you turn on risk detection, its agent review feature, from the console on your own server. To request access, contact your Anthropic account team. Members of a Claude Console organization that already has access can sign in to the Claude Console at https://platform.claude.com and switch to that organization.